Hana attaches a credit token to requests from her translation agency's system. On live calls, the usage report says what became of the token. On the jobs she submits overnight in bulk, nothing is said about it, and she suspects a bug.

This is the defined behavior of the Claude beta Messages API. In the `BetaUsage` object, the `fallback_credit` field (a `BetaFallbackCreditUsage` object or null) gives the outcome of the `fallback_credit_token` presented on the request. It is present on every response to a non-batch request that carried a `fallback_credit_token`, in either redemption mode, and it is absent otherwise.

Batch items accept the token but ignore it, and they carry no outcome object. Hana should look for `fallback_credit` only on non-batch responses whose request included the token, and treat its absence from batch results as normal.